Keepers at a city zoo want a status page that names each visitor-guide assistant and shows its earlier revisions. The developer has searched for a dedicated permission for revision history and found none. On Claude Platform on AWS, reading agents takes two IAM actions in the `aws-external-anthropic` namespace:

```text
ListAgents   GET /v1/agents
GetAgent     GET /v1/agents/{id}
             GET /v1/agents/{id}/versions
```

`ListAgents` feeds the overview of all agents. `GetAgent` serves both the detail view of one agent and the list of its versions, so no third action is needed. A role holding only `ListAgents` could fill the overview but is not authorized for either detail route. Neither action covers a write, since creating, updating and archiving agents belong to `CreateAgent`, `UpdateAgent` and `ArchiveAgent`.